**Q: `computer_20251124` gives a 400 on Claude Fable 5.2. It worked on Claude Fable 5. Fix?**

Declare `computer_toolset_20260801` in its place. Claude Fable 5 accepts the `computer_20251124` computer use tool with its beta header, but Claude Fable 5.2 rejects a `tools` entry of that type with a 400 error on every platform except Amazon Bedrock.

The migration has two parts. First, replace the old tool declaration with the `computer_toolset_20260801` toolset. Second, update your agent loop for the toolset, since changing the declaration is not the whole job. Amazon Bedrock is the one platform where `computer_20251124` doesn't trigger this error on Claude Fable 5.2, so check where each deployment runs.